A junior associate covers several portfolio companies and notices that a general meeting checklist misses what is particular to each one: how it makes money, which numbers matter and which issues keep coming back. The venture firm Airtree handles this with a second Skill in Claude Cowork, alongside its board meeting preparation Skill. Skills are what Airtree staff create to automate routine tasks. According to Partner Jackie Vullinghs, this one pulls in company-specific insights of four kinds: business model context, key financial metrics, the competitor set, and recurring watch items specific to that company. The preparation Skill, by comparison, gathers board materials from Google Drive, Slack updates, web news and public market comparables, and checks them against the previous board preparation.